# How Claude Decides to Use a Skill

The skill-creator skill, part of Anthropic's claude-plugins-official GitHub repository, guides Claude through creating, improving and measuring skills. It also explains triggering, meaning Claude's choice to invoke a skill. It gives this explanation for Claude in general and names no particular model version.

By its account, each skill appears in Claude's `available_skills` list with two pieces of information: the name and the description. Claude uses the description to decide whether to consult the skill. That text comes from the description field in the frontmatter of the skill's SKILL.md file, which skill-creator calls the primary mechanism determining whether Claude invokes a skill. For this reason, skill-creator instructs Claude to offer a description optimization pass, aimed at better triggering accuracy, after a skill has been created or improved.

A matching description does not always lead to a trigger. Skill-creator says that Claude only consults skills for tasks it can't easily handle on its own. A simple, one-step request such as "read this PDF" may not trigger a skill even if the description matches perfectly, because Claude can do the job directly with basic tools. Complex, multi-step or specialized requests, in contrast, reliably trigger skills when the description matches.

This affects how a description is tested. The optimization uses trigger eval queries, which are sample user prompts labeled with whether the skill should fire. Skill-creator asks that these be substantive enough that Claude would actually benefit from consulting a skill. It calls a prompt like "read file X" a poor test case, since such a prompt won't trigger skills regardless of how good the description is.